**Getting 400s and the occasional 413 when creating sessions with seeded events. What should I check?**

For Claude Managed Agents session creation with `initial_events` (the events sent along with the create request), three conditions are worth checking for a 400:

- The list contains more than one `user.define_outcome` event.
- A `user.define_outcome` event has no `rubric`.
- There are more than 100 file-sourced `document` content blocks.

That last count is taken across the whole list, so spreading documents over several messages does not get around it. A 413 has a different cause: the request body is larger than 32 MB. Also confirm that the list has at most 50 events and uses only `user.message` and `user.define_outcome`. A failing event rejects the whole request, and no session is created.